`feed_messages` and `params.update` adjust a Ruby tool runner (the Claude SDK's beta tool loop, created with `client.beta.messages.tool_runner`) between steps. The first injects follow-up messages and takes a splat, not an array. The second modifies request parameters in place.

```ruby
runner.next_message
runner.feed_messages({role: "user", content: "Also check Boston."})
runner.params.update(max_tokens: 2048)
```

Reassigning `runner.params[:messages]` takes over the message history only when it's done inside an `each_message` or `each_streaming` block.